Named events became the only kind of streaming event in Claude API version `2023-06-01`. That version's new format for server-sent events (SSE) made every event a named event, where the stream had previously used data-only events. The same release removed the following event as unnecessary:

```
data: [DONE]
```